One copy of a hotel housekeeping scheduler reaches Claude through Claude Platform on AWS, and a second copy uses Claude Models on Google Cloud (Anthropic managed). The engineer writing the deployment settings would like to keep each workspace ID out of the Python files.

In the Anthropic Python SDK, these two routes use `AnthropicAWS` and `AnthropicGoogleCloud`. Both clients are in beta, and both take a workspace ID. Each reads its own environment variable, so the settings need a different name per deployment:

```bash
# AnthropicAWS
export ANTHROPIC_AWS_WORKSPACE_ID="your-workspace-id"

# AnthropicGoogleCloud
export ANTHROPIC_GOOGLE_CLOUD_WORKSPACE_ID="your-workspace-id"
```

The alternative is to supply the value in code through the `workspace_id` constructor argument, which has the same name on both clients:

```python
from anthropic import AnthropicAWS

client = AnthropicAWS(workspace_id="your-workspace-id")
```